# Review Comments: Managed Configuration for Claude Desktop v1.46388.1

A reviewer's notes on a proposed configuration for a third-party (3P) deployment of Claude Desktop, targeting v1.46388.1 (2026-09-04). The proposal includes this edit to served configuration:

```diff
- bootstrap.relaunchEnforcementHours
+ lifecycle.relaunchEnforcementHours
```

**Restart window: correct.** The key sets the hours before a restart becomes required, and this release read it only under `lifecycle`. Devices on earlier versions do not read the new path. Leave the name alone in flat-format and device-management configuration, where it did not change.

**`configRecheckIntervalMinutes` set to 1: change requested.** The key was introduced with a range of 2 to 30 minutes for how often a running app re-checks managed configuration. Pick a value in range, or omit it for 10 minutes; the app used to check every 30. A served value applies with no restart, and device management can also carry the key.

**`sshClientPath` set to `ssh`: change requested.** This beta setting takes the absolute path of the OpenSSH program that the app runs for SSH sessions. If the intent is the first `ssh` on the user's PATH, leave it unset.

**`disableBypassPermissionsMode`: approved.** Note in the change description that it removes bypass permissions mode from Cowork tasks as well as Code sessions, so Claude always follows the configured permission policy in both.

**`allowedPluginMarketplaces` entry marked `required` with no commit SHA: change requested.** This release showed unpinned `auto_install` or `required` entries as available with a configuration warning, where they used to be removed from the marketplace list. Pin a commit SHA, or supply `manifestSha256` for a `url` source.